# Prompt review: tightening requests to Claude Tag in Slack

A teammate drafted several messages for Claude Tag. Each draft appears below with a review comment and a stronger version.

**Draft: "@Claude fix this bug"**

Neither the repository nor the end product is stated. The bug-fix starter supplies both:

```text
in acme/data-pipeline, reproduce the bug in this thread, fix it, and open a draft PR
```

**Draft: "@Claude fix all of these issues"**

These issues are independent, so they can be fanned out, meaning one Slack thread per task. Say where each fix happens, what it should produce, and where the links go:

```text
@Claude for each of these issues, start a new thread in this channel and fix it there. Open a draft PR in each, and post the links here when the threads are up.
```

**Draft: "@Claude how are signups?"**

A data question should name the measure and the interval. This version also points to the conversation above it:

```text
show signup growth by week, and explain the dips discussed above
```

**Draft: "@Claude retention policy?"**

When the answer sits in your docs, ask for the document along with the answer:

```text
what's our policy on data retention, and which doc says so?
```

**Draft: "@Claude any news on Acme?"**

To pull deal state, identify the deal:

```text
what's the state of the Acme renewal?
```